Halfway through a stream, a podcast production assistant received the start of an instruction to publish an episode: the title came through, the release date broke off, and nothing followed. The developer's idea was to close the fragment by hand and include it in the next turn so Claude could finish it.

That repair is wrong for strict tool use (`strict: true` on a Claude API tool definition), here with `claude-opus-5-6`. A streamed strict call can end unfinished after part of it has arrived. The signs are specific: the `tool_use` block stays open, it never receives a `content_block_stop` event, its input is cut short, and no other block comes after it.

An open block must not be sent back in the next request. The assistant should record which blocks received `content_block_stop`, leave the open one out of the messages it sends next, and not publish anything from that response.